What a company demands of its vendors in a data processing agreement (DPA) is the controller-side mirror of what it will accept as a processor, so the same questions about terms like audit rights, breach notification and deletion are asked in reverse. One more question identifies the term that makes the company say no outright, its automatic reject. Both belong to the DPA questions in the cold-start interview of the privacy-legal plugin, part of Anthropic's claude-for-legal repository.